**`tool_use` and `tool_result` blocks in the Claude Messages API**

A `tool_use` block is how a call to a client tool (one the developer runs) appears in a Claude Messages API response. It carries an `id`, the tool's `name` and the generated `input`:

```json
{
  "type": "tool_use",
  "id": "toolu_01D7FLrfh4GYq7yT1ULFeyMV",
  "name": "get_stock_price",
  "input": { "ticker": "^GSPC" }
}
```

A `tool_result` block is the developer's reply, placed in a subsequent `user` message. Its `tool_use_id` repeats the `id` of the call it answers:

```json
{
  "type": "tool_result",
  "tool_use_id": "toolu_01D7FLrfh4GYq7yT1ULFeyMV",
  "content": "259.75 USD"
}
```